A third-party calendar connector re-lists its tools whenever it reconnects, and a tutoring marketplace's booking agent on Claude Mythos 5.1 loses its earlier reasoning each time. The team isn't using the `inline-tools-2026-09-15` beta.

Preserved thinking on Claude Mythos 5.1 ties each `thinking` block to the `tools` that produced it, and without that beta a re-listing connector has no natural append-only form. The deliverable is then a decision, not a code change. The team measures the cost, explicitly sets `"error"` (fail loudly) or `"drop_block"` (degrade, keep serving), and logs `input_transformations` or the 400s.

The migration report files this under "Causes measured and decided", stating what was measured, what keeping the edit costs and which setting was chosen. Since `"error"` never goes to production while a measured but unfixed cause remains, `"drop_block"` is the setting here.